Editor settings, Claude configuration and git's hooks and config stay unwritable inside the sandbox automatically. Concretely, writes fail under `.idea/` and `.vscode/`, under `.claude/agents/` and `.claude/commands/`, and at `.git/config` and `.git/hooks/`. A worktree or submodule working directory has a `.git` file in place of a directory, and on Linux a sandboxed command can read that file but cannot modify, move or delete it. Anthropic Sandbox Runtime (srt) lists these under its always-blocked directories.